# Decision guide: what Anthropic's BAA covers in three setups

Coverage under Anthropic's Business Associate Agreement (BAA) depends on how an organization is set up. On Claude Enterprise, enabling HIPAA is one step. Applying the HIPAA configuration to Claude Code (local mode) and Claude Cowork (local mode) is a separate step that the Primary Owner takes.

**Claude Enterprise with HIPAA enabled, configuration not applied.** Members keep access to Claude Code and Cowork wherever an Owner has them turned on, but access does not mean coverage.

| Product | Coverage |
|---|---|
| Claude Code in the terminal and in the Code tab of Claude Desktop, with zero data retention (ZDR) for Claude Code | Covered through ZDR, which only qualified accounts can get |
| Claude Code without ZDR for Claude Code | Not covered |
| Cowork | Not covered |

**Claude Enterprise with the configuration applied.** This is the setup to choose if members need Cowork (local mode) under the BAA. With the Compliance API turned on, local sessions from Claude Code and Cowork can be read there for up to 30 days, and that access is covered. ZDR changes the result: an organization that has ZDR for Claude Code gets no Claude Code sessions captured. The configuration also removes Claude Code usage analytics, while `/usage`, `/stats` and `/insights` in the terminal remain available and covered.

**A HIPAA-ready API organization.** Developers building on the Anthropic API follow a different feature list. The Token Counting API, Models API, Org Management API, Compliance API and Computer Use are among the Eligible Services under versions of the BAA accepted after 4/1/26.